About a minute is usually enough for Claude to stop notifying a signed-out Claude Enterprise member's phones, browsers, and desktop apps, though on rare occasions the wait is longer. The delay exists because this step of the Admin API's beta request `POST /v1/organizations/users/{user_id}/sign_out` is asynchronous, and receiving a 200 doesn't tell you that it has finished. The notifications stop once the request has removed the person's push-notification registrations, which are attached to the account rather than to the organization.